The Files API is not available as an input source on `bedrock-mantle`, the Claude in Amazon Bedrock endpoint that serves the Messages API at `/anthropic/v1/messages`. URL sources are missing there too, for images and for documents alike. These two items, URL sources and the Files API, make up the input-source category of features that `bedrock-mantle` does not support.